**The 32-character minimum for the HTTP server's token**

Thirty-two characters is the minimum token length accepted by the HTTP mode of the TypeScript MCP server for Claude Managed Agents in the anthropics/claude-quickstarts repository. A shorter token is treated like one that is absent from `.env`, the file that `bun run http` loads from the `managed-agents/mcp-server-typescript` directory. In both cases the server stops, and the error names the variable to fix:

```
FATAL: MANAGED_AGENTS_MCP_TOKEN must be set
```